**Q: I do most of my work in Claude Code. I assumed Anthropic's Finance & Accounting plugin only runs in Cowork, so it's useless to me, right?**

No, it works in Claude Code too. The Finance & Accounting plugin, kept in Anthropic's GitHub repository anthropics/knowledge-work-plugins, is primarily designed for Cowork, Anthropic's agentic desktop application, but Claude Code is also supported.

The plugin supports six areas of accounting work: month-end close, journal entry preparation, account reconciliation, financial statement generation, variance analysis and SOX (Sarbanes-Oxley) audit support. Its README adds a warning that applies to all of them: the plugin does not provide financial, tax or audit advice, and qualified financial professionals should review its outputs before they go into financial reporting, regulatory filings or audit documentation.